**We never requested `offline_access`. How do I get a new access token for a linked customer, and does that kill the old one?**

Without an approved `offline_access` scope, the connection has no refresh token. In Claude Platform OAuth Linked billing (beta), the way to a new access token on such an active connection is to send the customer to approve again with the same `scope`. Don't unlink for this.

The new approval does not revoke the earlier access token, though. That matters if a token leaked: approving again would leave it unrevoked. In that case, unlink the customer first, which makes the connection's OAuth tokens stop working, and then have them approve again.